Placing orders, moving money and accessing a trading account are three things that no tool in this integration can do. The integration is Polywhaler, the Claude marketplace plugin for researching large prediction market trades. Every tool it offers only reads data, with a single exception for the watchlist, where Claude can follow and unfollow wallets if the user allowed that when connecting.